**Q: My shoppers are in a different time zone from my server. How does a commerce-agents agent know what time it is for them?**

You have to tell it. The example host in `anthropics/commerce-agents` calls `datetime.now()`, which gives the server's clock rather than the user's. For that reason, the commerce-builder plugin's `/scaffold-commerce-agent` command says to pass the user's IANA `timezone`, or a timezone-aware `now`, on the session context. The scaffold interview raises the time zone in its identity question, where the answer is the user's zone if requests name times. If you skip that question, the default is the server's clock.